The Anthropic TypeScript SDK is the library for reaching the Claude API from code written in TypeScript or JavaScript. It is published on npm under the package name `@anthropic-ai/sdk`, and one command adds it to a project:

```bash
npm install @anthropic-ai/sdk
```

Projects written in TypeScript should use version 5.0 of the language or a later one, since that is the range the SDK supports.